**What extra setup does the self-hosted Agent Proxy need to get Google Cloud ID tokens when its credential file uses Workload Identity Federation?**

Two things. The credential file must include `service_account_impersonation_url`, because Claude Code's self-hosted Agent Proxy needs it for ID tokens with federation. The federated principal must also hold the Service Account Token Creator role on the service account.

That role requirement also applies if the file uses service account impersonation. In that case, the source credentials need Service Account Token Creator on the service account. ID tokens are what the proxy adds to sessions' requests for a secrets file entry with `identity: gcp_id_token`.